Claude summarizes a colleague's email for Owen, a procurement lead, and then declines to open two of its attachments: a tagged Excel forecast and a PDF quote that asks for a password. The message itself has no restriction, which puzzles him.

Under sensitivity label blocking, an attachment can be refused separately from its email. This beta feature for Claude Enterprise plans lets Owners block chosen Microsoft Purview sensitivity labels. The Microsoft 365 connector refuses to open a Word, Excel, PowerPoint, or PDF attachment with a blocked label, even when the email itself isn't blocked. That accounts for the forecast.

A second rule accounts for the quote: password-protected PDFs and encrypted Office attachments are refused regardless of their label. Owen can keep working with the email body in Claude and open those two files himself.